An insurance-quote assistant on `claude-sonnet-5-6` has a generic dispatcher: whenever any tool looks slow, it replies "still working" and promises the real answer later. The tool list includes the company's own `price_policy` tool, the memory tool, a tool from the MCP connector, and the wait tool.

With async tools on the Messages API, "still working" is a running result: a `tool_result` block with `status: "running"` that leaves the call open. Only a call to a custom tool that the request defines can be answered this way. Here that means `price_policy` alone.

The excluded calls are those to server tools, tools of the MCP connector, the wait tool itself, and Anthropic-schema client tools such as bash, text editor, memory and computer use. The dispatcher should check the tool's kind first. For `wait`, the application leaves the call unanswered while it waits and then sends an ordinary result.